**Q: We found that an allowed domain entry is overriding our Claude Tag federated connection, so Claude's requests arrive without a token. But if I delete the entry, won't Claude lose access to that host?**

It won't lose the requests the connection covers. A federated connection allows those requests by itself, with no domain entry needed. The entry is what causes the problem: it attaches no credential, and it's used in place of the connection when it applies at a narrower scope, or at the same scope and was added first.

Remove the entry, or change it so it no longer covers the connection's hosts. If you need to keep an entry that also covers other hosts, such as `*`, apply the connection's bundle at the entry's scope or a narrower one, then remove and re-add the entry.